Nadia, Primary Owner of an education nonprofit's Claude Team plan, has just finished connecting two GitHub repositories so Claude can check incoming changes. Before announcing it to the developers, she wants proof that it works.

To verify the setup of Code Review for Claude Code, she opens a test pull request. What happens next depends on the trigger she chose for that repository. With an automatic trigger ("Once after PR creation" or "After every push"), a check run named **Claude Code Review** should appear within a few minutes. With the Manual trigger, she starts the first review herself by commenting on the pull request:

```
@claude review
```

Code Review is available on Team and Enterprise plans and isn't available for organizations with zero data retention enabled.